Each new Claude Managed Agents session (beta) has to say which existing agent it runs, and the Anthropic Java SDK offers two ways to say so in a `client.beta().sessions().create` request. The short route hands over the agent's ID with `.agent(agent.id())`. Code that prefers a typed object can build one instead, starting from `BetaManagedAgentsAgentParams.builder()` and finishing with `build()`.